apps.extensions.modelcontextprotocol.io is the site where the API documentation for MCP Apps is published. MCP Apps is the official extension for interactive user interfaces over the Model Context Protocol (MCP). Alongside the API documentation, the MCP Apps Working Group points to two guides, one titled "MCP Apps overview" and the other titled "Build an MCP App".